In Rust, Ruby and PHP, installing the beta SDK client for Claude Models on Google Cloud (Anthropic managed) takes two packages per language. A Rust project runs two Cargo commands:

```bash
cargo add anthropic --features google-cloud
cargo add tokio --features macros,rt-multi-thread
```

The other two languages pair Anthropic's SDK with a Google auth package in a single command. For Ruby it is `gem install anthropic googleauth`, and for PHP it is `composer require anthropic-ai/sdk google/auth`.